**Comparing the Scanning Types in the Snyk Security Plugin for Claude**

The Snyk Security plugin in the Claude marketplace supports five scanning types: SAST, SCA, IaC, Container Security and SBOM/AIBOM (Software/AI Bills of Materials). The first four are easiest to tell apart by what each one examines and what it looks for, as described in the plugin's listing.

| Type | Full name | What it examines | What it looks for |
|---|---|---|---|
| SAST | Static Application Security Testing | Source code | Security vulnerabilities |
| SCA | Software Composition Analysis | Open source dependencies | Vulnerabilities |
| IaC | Infrastructure as Code | Cloud infrastructure | Security misconfigurations |
| Container Security | Container Security | Container images | Vulnerabilities |

SAST and SCA both search for vulnerabilities, but in different places. SAST analyzes source code, while SCA is directed at the open source dependencies of an application. Container Security also looks for vulnerabilities, and its target is the container image. IaC scanning is the one type whose findings are described with a different word: it finds security misconfigurations in cloud infrastructure.

Among the plugin's tools, six have names that refer to scanning or to bills of materials:

- `snyk_code_scan`
- `snyk_sca_scan`
- `snyk_iac_scan`
- `snyk_container_scan`
- `snyk_sbom_scan`
- `snyk_aibom`

Six tools stand beside five scanning types because SBOM and AIBOM share a single entry in the list of types, while each abbreviation appears in a separate tool name. Of the six names, `snyk_aibom` is the only one without the `_scan` suffix.